The send button in a water utility's meter-anomaly chat re-enables whenever a thread status event says idle. During big analyses it flickers on and off, even though the main agent is not what changed.

The extra events come from the threads of a workflow run, the multi-thread job that dynamic workflows start in Claude Managed Agents (beta). Their lifecycle events, `session.thread_created` and the `session.thread_status_*` family, are cross-posted to the session's primary thread. Their message events are not. Thread webhooks are sent for them too, as for any child thread.

A handler that treats every status event on the primary stream as the primary thread's own will misread these. Each event's `session_thread_id` says which thread it describes, so the chat compares that value with the primary thread's ID and lets only matching events affect the button.